**The format of `requestState`**

`requestState` is an optional, opaque string in an MCP `InputRequiredResult`, the response that asks the client for more input under the 2026-07-28 Multi Round-Trip Requests pattern. Only the server gives it meaning, and the server may encode it in any format, for example base64-encoded JSON, an encrypted JWT or serialized binary. Clients MUST NOT inspect, parse, modify or make assumptions about what it contains.

```json
{
  "jsonrpc": "2.0",
  "id": 1,
  "result": {
    "resultType": "input_required",
    "requestState": "AEAD-protected blob"
  }
}
```